**Updating old managed-configuration values in Claude Desktop**

October 7, 2026, 12:00 PM Pacific Time was set as the last moment several older values would be accepted in third-party (3P) managed configuration. The required rewrites were:

- Use `ask` wherever `builtinToolPolicy`, `managedMcpServers[].toolPolicy` or `orgPluginSettings[].tools[].permission` held `ask-session`.
- Use a JSON object, not a string or list, for `bootstrapHeaders`, `otlpResourceAttributes`, `otlpHeaders` and `inferenceCustomHeaders`.
- Use `inferenceCredentialKind: "interactive"` instead of `sso` in `inferenceGatewayAuthScheme`.
- Delete `inferenceGatewayAuthScheme` if it held `auto`, because the default is `bearer`.

These deprecations came with Claude Desktop v1.40609.0 on 2026-08-27.